**I've set up plenty of integrations, so just the distinction, please: write access versus send access in the Spark plugin for Claude.**

In the Spark plugin, write access covers drafting, triage and contact management. Send access covers sending drafts and managing calendar events. Neither is available unless you have enabled it for the account or shared inbox in question, through the access level (read-only, triage or send) set in Spark Desktop > Settings > AI Agents. Composing a reply is a write action, while sending that reply or creating a calendar event is a send action.